**If one model is only slightly more reliable per step than another, does that really matter for an agent product like Tasklet?**

It does, by the reasoning in Anthropic's Tasklet case study, because the difference compounds. A single Tasklet task might require the agent to make dozens or hundreds of tool calls. The case study's examples include reading an email, looking up a contact in a CRM, drafting a reply, checking a calendar and updating a spreadsheet. Across that many steps, a small reliability gap at each one becomes a large gap in the success rate of the full workflow.